**Is `any` usable on `claude-opus-5`? I heard it gets rejected**

Python SDK. Someone told me `tool_choice` type `any` just returns errors now, so I've avoided it. I need one tool call per response.

**Answer:** That applies to models without forced tool use, which reject `any` with a 400 error. Claude Opus 5 supports forced tool use, so `any` works on it, and adding `disable_parallel_tool_use` makes it call exactly one tool:

```python
client = Anthropic()

response = client.messages.create(
    model="claude-opus-5",
    max_tokens=1024,
    tools=[
        {
            "name": "get_weather",
            "description": "Get the current weather in a given location",
            "input_schema": {
                "type": "object",
                "properties": {"location": {"type": "string"}},
                "required": ["location"],
            },
        }
    ],
    tool_choice={"type": "any", "disable_parallel_tool_use": True},
    messages=[
        {
            "role": "user",
            "content": "What is the weather in San Francisco and New York?",
        }
    ],
)
print(response.content)
```

If you later change `model`, confirm that the new one supports forced tool use too.